`pip install -U "anthropic"` is the Python install step for Claude in Microsoft Foundry, and it brings in the main Anthropic SDK. TypeScript differs by using a dedicated Foundry package. In both languages, Microsoft Entra ID authentication adds the Azure Identity library.

```bash
# Python
pip install -U "anthropic"
pip install azure-identity   # Entra ID only

# TypeScript
npm install @anthropic-ai/foundry-sdk
npm install @azure/identity   # Entra ID only
```